**I set `"url": "http://localhost:3000/admin?tab=users"` in my launch.json and Claude Desktop reports a configuration error. Localhost is allowed, isn't it?**

Localhost is allowed, but the path and query are not. In `.claude/launch.json`, which configures preview servers for the Claude Desktop Code tab, a localhost `url` opens directly, just as the default port address does. That covers `localhost`, any `*.localhost` subdomain, `127.0.0.1`, and `::1`.

For security, such a `url` has to be the server's origin and nothing more, and its port has to equal the entry's port. A path, a query, or a port mismatch each produces a configuration error that names the url and shows the fix. Trim yours to `http://localhost:3000` and confirm that the entry's `port` is 3000.